After sending fixes to two different Model Context Protocol (MCP) repositories, one for an SDK and one for documentation, Aisha noticed that each handled her pull request differently. She wondered who sets those rules and how those people got their access.

SEP-932, the Specification Enhancement Proposal created on 2025-07-08 that established MCP governance, defined a role called Maintainer. Maintainers were made responsible for specific components, such as SDKs or documentation. They have write/admin access to their repositories, and they may establish component-specific processes, so two components can legitimately work differently.

Maintainers are appointed by Core Maintainers, the level above them, whereas Contributors like Aisha need no approval to take part. Her practical step is to follow whatever process the Maintainers of each component have set. SEP-932 is Final and historical, and does not reflect later changes.